A developer building a quick-reply support widget switched off the model's thinking in her agent options. After moving to a different model, she noticed the session was thinking anyway and assumed her setting had a typo.

Her setting was valid. In version 0.3.300 of the TypeScript Claude Agent SDK, both ways of disabling thinking were changed to run as adaptive thinking on models that can't turn thinking off:

```ts
thinking: { type: 'disabled' }
```

```ts
maxThinkingTokens: 0
```

The change concerned only models that cannot have thinking disabled. On one of those, the SDK ran either option as adaptive thinking, so swapping one form for the other makes no difference. If her widget truly needs thinking off, she has to use a model that allows thinking to be turned off.